**URI parameters in templated MCP resources (Python SDK)**

A templated resource is a Model Context Protocol (MCP) resource whose URI contains parameters, such as `{doc_id}` in `docs://documents/{doc_id}`. The MCP Python SDK automatically parses those parameters from the URI and passes them to the resource function as keyword arguments. The names in the URI template thus become the function's arguments, as `doc_id` does below, where `docs` maps IDs to document contents.

```python
@mcp.resource(
    "docs://documents/{doc_id}",
    mime_type="text/plain"
)
def fetch_doc(doc_id: str) -> str:
    if doc_id not in docs:
        raise ValueError(f"Doc with id {doc_id} not found")
    return docs[doc_id]
```